**Marketplace Considerations for Commands**

`marketplace-considerations.md` is a reference file in the command-development skill of the plugin-dev plugin, which lives in the GitHub repository anthropics/claude-plugins-official. It gives guidelines for writing Claude Code slash commands that will be distributed through marketplaces. According to the file, these commands need more consideration than commands written for personal use, for three reasons: they must work across environments, they must handle diverse use cases, and they must provide an excellent user experience for unknown users.